**PHP SDK: the message wants `safeguards_storage` at `none` "first". First before what?**

*My workspace request for Enterprise Frontier Safeguards came back from the Claude Admin API saying some changes might have been saved and others not.*

Before you resend the request. Set that field to `none`, then send the same request again. Changes that were already saved aren't repeated. In PHP the field is named `safeguardsStorage`, as it is in Java, while C# and Go call it `SafeguardsStorage`. The `none` step applies only if the response's message asks for it; otherwise just resend. One case is different: a create request that returns `workspace_created_incomplete` must not be sent again, because that makes a second workspace. Enterprise Frontier Safeguards is in beta.